Two `/v1/files` requests, run in order, retrieve what an agent wrote to `/mnt/session/outputs/` during a Claude Managed Agents (beta) session. `GET /v1/files?scope_id=$SESSION_ID` comes first and lists the session's files. `GET /v1/files/$FILE_ID/content` follows, once per file you want, and downloads it.

```bash
curl "https://api.anthropic.com/v1/files?scope_id=$SESSION_ID" \
  -H "x-api-key: $ANTHROPIC_API_KEY" \
  -H "anthropic-version: 2026-10-21" \
  -H "anthropic-beta: managed-agents-2026-04-01"

curl "https://api.anthropic.com/v1/files/$FILE_ID/content" \
  -H "x-api-key: $ANTHROPIC_API_KEY" \
  -H "anthropic-version: 2026-10-21" \
  -o downloaded_file.txt
```

The first request is keyed by the session ID and the second by a file ID.